`-api-version` (variable `CMA_DISPATCHER_API_VERSION`) tells `cma-dispatcher`, the Kubernetes dispatcher for Claude Managed Agents sandboxes, which `agents.x-k8s.io` version to use. It accepts `v1beta1`, which is the default, `v1alpha1`, or `auto`. With `auto` the dispatcher asks the cluster at start, and that value needs `-claim-mode`, the flag that chooses between `sandbox_claim` and `direct`, to be set as well.